**I read about streaming JSON and about web search citations with structured outputs. Does either apply to Claude Sonnet 4.6?**

Neither one does. Anthropic's "Streaming structured outputs" guide covers only models later than Claude 5.5, and so does the note on citations with web search in the main structured outputs guide. Claude Sonnet 4.6 belongs to the earlier group, which is Claude Mythos Preview plus every model with a version number of 5.5 or lower.

One streaming difference is worth knowing for that group: on Claude Sonnet 4.6 and its peers, structured outputs (responses shaped by your JSON schema) stream in smaller pieces than they do on later models. Don't treat the later-model descriptions as a specification for your Claude API integration on this model.